Matter files, a practice profile (the file describing a lawyer's playbook) and research connectors are all within reach of a random skill installed from GitHub, according to the Claude for Legal README. The README adds that no one certifies community skills, even though dozens already appear in registries like Lawvable and the `lpm-skills` registry from LegalOps Consulting. That gap is the stated reason for the trust layer in the `legal-builder-hub` plugin.